Brisk Teaching is a connector listed in the Claude marketplace on claude.com. It brings a teacher's classroom toolkit into Claude, and its stated job is to turn a teacher's ideas into three kinds of output: interactive student activities, standards-aligned materials and teaching resources. The listing's own summary line reads, "Turn your ideas into interactive student activities, standards-aligned materials, and teaching resources."